App lifecycle is one of the in-scope areas of the MCP Apps Working Group, which maintains the official Model Context Protocol (MCP) extension for interactive user interfaces. The area covers four stages of an MCP app: how it is declared, initialized, persisted, and torn down. UI resource declaration and tool metadata are included. The lifecycle of the base MCP protocol is a separate matter that this group does not own.